**Why a Claude Desktop 3P configuration with a token in it won't save**

A recognized API key, token, or secret placed anywhere in a Claude Desktop 3P configuration is rejected when an administrator tries to save it. The only secret allowed through is a Google Desktop-app OAuth client's client secret, and only in the Google sign-in settings for the inference provider or for a managed MCP server. This refusal comes from the Enterprise Admin Console, which Anthropic hosts. It offers no place for passwords, bearer tokens, or API keys, so they belong outside it.